**Q: I'm fairly new to Power BI and my percentage calculation looks fine on each row but weird in the subtotal line. Does the Power BI Skills - Automations.app plugin for Claude have anything for formula problems like that?**

It does: the skill to look at is `power-bi-dax-measures`. A DAX measure is a calculation written in DAX, the formula language of Power BI. According to the plugin's Claude marketplace listing, this skill is there to "Draft and debug Power BI DAX measures, filter context, ratios, and subtotal behavior." A percentage that looks wrong in a subtotal touches two of those topics directly, ratios and subtotal behavior. The skill's stated purpose includes both writing a new measure and debugging one that already exists.